When a new session continues the support-desk work in anthropics/single-agent-loop-kit, it needs to know where to resume. The rule is to start at the first status box that is not ticked and, after that, at the first unticked worklist item. The boxes mark two milestones: "Verdicts agreed with the person (end of step 0)" and "Main eval agreed and baseline measured (end of step 1)". They form the Status checklist of the single loop plan, the `PLAN.md` in the example's as-tool run, audited 2026-10-09.